An IT administrator at an accounting firm keeps an inventory of what each Claude plugin exposes. Staff want to use Autosheet, the Claude marketplace plugin from Talarian that runs a spreadsheet agent directly in Google Sheets, and he needs the exact tool names for his records.

The Autosheet listing shows six tools:

```
autosheet_start_agent_google_sheets_spreadsheet
autosheet_follow_up_agent
autosheet_get_agent
autosheet_stop_agent
autosheet_get_account
autosheet_copy_tab_from_one_spreadsheet_to_another
```

Every name begins with the prefix `autosheet_`. Four of the six names refer to the agent, with the words start, follow up, get and stop. One refers to the account, and one refers to copying a tab from one spreadsheet to another. The accountants themselves work by giving Claude a plain-language prompt and a Google Sheets URL or ID, after which Autosheet launches an agent on that spreadsheet and returns the result.